# Forum answer: "My Claude agent loop treats every response as done or failed. Is that enough?"

> My TypeScript loop marks `end_turn` as success and everything else as an error. Tasks keep dying halfway. What am I missing?

Two buckets are too few. The `stop_reason` field on a Claude API response explains why generation stopped, and several of its values are neither a finish nor a failure.

Your dying tasks are probably the ones that were meant to continue. When you see `tool_use`, Claude is asking for a tool call, and your job is to execute the tool and carry on. When you see `pause_turn`, which belongs to agentic flows, the model has paused and you can resume it. Treating either as an error abandons work in progress.

You are right that `end_turn` is the natural finish. Its neighbor `stop_sequence` tells you that output reached a custom stop sequence. Then there is `max_tokens`, where the limit cut generation off. Fix that one by raising the `max_tokens` value or by switching to streaming.

One value does deserve a hard stop: `schema_enforcement_failed`. It says the output never conformed to your schema. Throw the output away, and make sure your loop runs no tools for it. A check placed ahead of your tool-execution step does this:

```typescript
if (response.stop_reason === "schema_enforcement_failed") {
  throw new Error("Output never matched the schema; discarded");
}
if (response.stop_reason === "tool_use") {
  // execute the tool and continue the loop
}
```